When several policies on a Claude apps gateway match the same developer, an administrator may want them all to take effect rather than just the first match. Claude Code 2.1.316 (October 31, 2026) made that possible: the matching policies combine, with each one merged over those that appear beneath it in the list. The mode is chosen by setting `managed.policy_mode` to `layered`.